**Q: I administer a self-hosted Claude Managed Agents server with lots of agents. Can I restrict web access once for all of them? I'd also like to stage the limits before enabling the tools.**

Server-wide limits exist, but you can't stage them that way, because adding any one of them also turns on web tools (`web_search` and `web_fetch`). There are three settings. `web_tools.allowed_domains` confines agents to listed domains and their subdomains. `web_tools.blocked_domains` blocks listed domains and can't be combined with allowed domains. `web_tools.max_content_tokens` caps how many tokens of each fetched page the model reads. Once you apply the change, they cover every agent on the server. Confirm provider support, and gateway forwarding if you use a model gateway, before adding them.